**Hypothetical: planning is done, so my later requests stop listing the advisor tool. Is that request guaranteed to succeed?**

Not guaranteed. With the Claude API advisor tool (beta) absent from `tools`, the model can't call the advisor on that turn, and earlier `advisor_tool_result` blocks are accepted as long as you still send the `advisor-tool-2026-03-01` beta header.

A 400 remains possible in two cases. One is a pending advisor call: after `pause_turn`, or with `tool_use` in the same turn. The other is the history-editing check: removal edits `tools` and invalidates thinking blocks already in the history. Where the check is enforced (every account on Claude Opus 5.6, Claude Sonnet 5.6, Claude Fable 5.2 and Claude Mythos 5.2), that returns a 400 unless `thinking.block_binding.prefix_mismatch_behavior` is `"drop_block"` (beta `thinking-binding-controls-2026-08-01`) on that request and every later one.